**Giving a subagent full access, or narrowing it (Claude Agent SDK)**

A developer who wants a subagent (a separate agent instance spawned by the main agent) to inherit all the tools available to subagents does not need to enumerate them. Full access is what a Claude Agent SDK subagent gets when its definition says nothing about tools. Narrowing that access takes an explicit setting, and the setting is the `tools` field of the definition. The TypeScript object below has no `tools` field, so nothing is restricted:

```typescript
const agents = {
  "helper": {
    description: "Handles general coding tasks",
    prompt: "You complete the coding task you are given."
  }
};
```